A chess training site explains each move to players using Claude Opus 5.5 with `"speed": "fast"`, the fast mode setting. Its platform doesn't offer fast mode for Claude Opus 5.6, where the setting would return an error.

Developers on Claude Opus 5.5 or Claude Opus 5 have two options in this position: use Claude Opus 5.5, or move the request to standard speed. The site keeps Claude Opus 5.5 for blitz games and converts its post-game reviews. The Messages API request before:

```json
{
  "model": "claude-opus-5-5",
  "max_tokens": 4096,
  "speed": "fast",
  "messages": [{ "role": "user", "content": "..." }]
}
```

After, on Claude Opus 5.6 at standard speed:

```json
{
  "model": "claude-opus-5-6",
  "max_tokens": 4096,
  "messages": [{ "role": "user", "content": "..." }]
}
```

The model ID changes and the `speed` line goes, while `max_tokens` and `messages` stay put. If the request sends the `fast-mode-2026-02-01` beta header, that is removed too.